`azure_base_url` and `gcp_base_url`, the keys that route the Claude Office add-in's Foundry direct and Vertex AI direct connections through an organization's gateway, need manual handling until the add-in's setup wizard accepts them. An admin has two options: edit the generated manifest URL by hand to add the key, or deliver the key per user through a bootstrap endpoint. Existing users are not switched automatically. Anyone who connected before the key was set keeps a direct connection until they log out and sign in again, and logging out deletes saved Claude for Outlook conversations and writing style.